**New to Bedrock here. Why does the Claude Opus 5.6 ID start with `global`, and can I replace it with the geography prefix my older model uses?**

In `global.anthropic.claude-opus-5-6`, the Amazon Bedrock ID for the `bedrock-runtime` endpoint, the `global` prefix permits AWS to route your requests anywhere in the world. Keeping requests inside a single geography takes that geography's prefix instead.

Whether you can reuse your existing prefix is something to confirm, not assume. Claude Opus 5.6 might not accept the prefix that your current model ID has. Look up which prefixes Claude Opus 5.6 takes on Amazon Bedrock before you switch, so you know whether your present routing can continue with the new model.